**`journaled(prompt, lambda: run_subagent(model, prompt))` covers verifiers too**

`journaled(prompt, lambda: run_subagent(model, prompt))` returns a stored result for that exact prompt, looked up by its SHA-256 in a local JSON journal, or runs a subagent and records the output. Anthropic's Python orchestration mode example for the Claude API calls it from `run_one`, which handles subtask agents and verifier agents alike. An exception is caught there and replaced by `(subagent failed: <type>: <error>)`, so the run carries on.

```python
def run_one(prompt: str) -> str:
    try:
        return journaled(prompt, lambda: run_subagent(model, prompt))
    except Exception as error:
        return f"(subagent failed: {type(error).__name__}: {error})"
```